**Rails app here. Do I need a Python sidecar just to get Claude's automatic tool loop?**

You don't, because Anthropic's Ruby SDK includes it. The feature is called the tool runner: it executes tools when Claude calls them, handles the request/response cycle and manages conversation state. Python, TypeScript and C# have it, and so do four more SDKs: Go, Java, PHP and Ruby. That makes seven languages in total, so your Rails service can use the runner directly. Keep in mind that the tool runner is in beta. If your app needs human-in-the-loop approval, custom logging or conditional execution, write a manual tool-use loop instead.